**Decision Guide: Which Operations Command to Run**

Anthropic's Operations plugin, published in anthropics/knowledge-work-plugins, offers six slash commands. Each is an explicit workflow that starts only when the user invokes it. Match the situation to the command.

**A vendor needs evaluating.** Run `/vendor-review`, which covers cost analysis, risk assessment, a contract summary and a renewal recommendation. Supply the vendor name or contract details, or upload a proposal. The output is a structured evaluation with cost analysis, risk flags and a recommendation.

**A change needs approval.** Use `/change-request` to create a change management request with impact analysis, a rollback plan and approval routing. Once you describe the change, you receive an impact analysis, risk assessment, rollback plan and communication template ready for approval.

**Team capacity is in question.** Choose `/capacity-plan`, which handles workload analysis, headcount modeling and utilization forecasting. It takes uploaded team data or a description of your resources, then returns utilization analysis, bottleneck identification and headcount recommendations.

**Leadership wants an update.** The `/status-report` command produces a report of project updates, KPIs (key performance indicators), risks and action items. Updates come from your connected tools, or the plugin asks you for input.

**A recurring task needs written procedures.** Invoke `/runbook` to create or update step-by-step procedures. With `/runbook monthly close process`, for example, a single walkthrough becomes a repeatable runbook that includes checklists, troubleshooting and escalation paths.

**A business process needs documenting.** The remaining command, `/process-doc`, serves that purpose.